**Wrapped MCP tools still ask before they run, right?**

*I'm moving a server from the MCP toolset to custom tools on a self-hosted sandbox, and I expect the approval behavior to carry over.*

It doesn't carry over. In Claude Managed Agents (beta), the MCP toolset defaults to the `always_ask` permission policy, while custom tools default to `always_allow`. Once an MCP (Model Context Protocol) tool is declared as a custom tool, the custom tool default is the one that applies. A declaration containing only `type`, `name`, `description` and `input_schema` therefore gets `always_allow`.

Add a policy to every wrapped tool. The field is `permission_policy`, spelled `permissionPolicy` in Java and PHP and `PermissionPolicy` in C# and Go.